A hotel group's engineer is writing a provisioning tool that sets up a shared line group in Zoom Phone for each front desk, edits it later and removes it when a property is sold. She needs the permissions for the whole life cycle. According to the granular scopes reference of the Zoom plugin for Claude, which lives in anthropics/knowledge-work-plugins and maps Zoom API endpoints to OAuth scopes, they are:

```
Create:  phone:write:shared_line_group
Get:     phone:read:shared_line_group
Update:  phone:update:shared_line_group
Delete:  phone:delete:shared_line_group
List:    phone:read:list_shared_line_groups
```

Every one is completed with `:admin` or `:master`, for example `phone:delete:shared_line_group:master`. The first four act on the resource `shared_line_group` with a different action each. The listing endpoint, titled "The list of shared line groups", uses the plural resource `list_shared_line_groups`.